Replacing an owner's next step during cleanup can erase real work, because the owner may have set it after a call, a Slack thread or a private note that no email reveals. Take a value of "wait for legal review" and a newer email suggesting a pricing review. Claude should display the existing text, ask whether to append or replace, propose "wait for legal review; then schedule pricing review," and write nothing until the owner approves. This handling of HubSpot's `hs_next_step` field is prescribed by `crm-autopilot`, a skill in Anthropic's small-business plugin.